**Q: The branch is definitely on our git host, yet the Claude Code session fails with `couldn't find remote ref`. Our self-hosted runner uses a custom `checkout` hook. Where should I look?**

Look inside the hook. A `checkout` hook is a lifecycle hook that runs in place of the runner's own clone, and a git command in it can print `couldn't find remote ref` to stderr before the hook exits non-zero. Find that command, then correct either the ref it asks for or the remote it fetches from. The runner gives the hook the revision that the session requested in `CLAUDE_RUNNER_REPO_REF`, so compare that value with what your command uses. After the fix, send the session a new message. Claude Code self-hosted environments are in public beta on Team and Enterprise plans.